**Top-level keys for an OAuth `auth` hash on a Managed Agents vault credential? Ruby.**

There are five: `type`, `mcp_server_url`, `access_token`, `expires_at` and `refresh`. A vault is where Claude Managed Agents keeps credentials for MCP servers, and you pass this hash as `auth:` to the beta method `client.beta.vaults.credentials.create`.

- `type` is `"mcp_oauth"`.
- `mcp_server_url` is the MCP server that the credential is for.
- `access_token` is the OAuth access token.
- `expires_at` is a timestamp string.
- `refresh` is a nested hash with the token-refresh details.

```ruby
auth = {
  type: "mcp_oauth",
  mcp_server_url: "https://mcp.slack.com/mcp",
  access_token: "xoxp-...",
  expires_at: "2026-04-15T00:00:00Z",
  refresh: {
    token_endpoint: "https://slack.com/api/oauth.v2.access",
    client_id: "1234567890.0987654321",
    scope: "channels:read chat:write",
    refresh_token: "xoxe-1-...",
    token_endpoint_auth: {type: "client_secret_post", client_secret: "abc123..."}
  }
}
```